# Memo to a new teammate: touching tools and system messages in our Claude API agent

Welcome aboard. Our agent sends earlier `thinking` blocks back to the Claude API on every request. Preserved thinking verifies those blocks with a prefix check, which looks at whether the conversation ahead of each block has changed, and the tool set counts. These are the rules I wish I had been given in my first week.

**Sort the tool list however you like.** The API keys the `tools` array by name and compares it as a set, so alphabetizing it does no harm. The freedom covers position only: the tools themselves have to stay the same.

**A deferred tool can ship mid-conversation.** An entry with `defer_loading: true` can be added without invalidating earlier thinking, as long as nothing has referenced it yet.

**Look twice at beta headers.** Headers are generally outside the comparison. The exception is a beta that has the API inject a tool server-side, such as code execution or the web-search fallback. Enabling one changes the tool set even though our request body has not changed by a byte, so a body diff will show you nothing.

**Leave old system messages alone.** Our history contains `role: "system"` messages placed mid-conversation, along with turn-scoped messages that have since been cleared. They can look like clutter. Kept in their original position and replayed verbatim, they pass the check, and that is the only handling the allowance covers. Please do not tidy them out of the history or polish their wording.

When a pull request touches any of these four areas, name the applicable rule in the description.